An IT developer at a logistics company is adding a chat review screen to an internal console. The console already holds a key starting with `sk-ant-admin01-...`, so she reuses it to list claude.ai chats, and every call comes back as 403 Forbidden.

The key type causes the error. That prefix marks an Admin API key, and the Compliance API's chat, file, project, and attachment endpoints are not available to Admin API keys. These Claude Enterprise endpoints need the `read:compliance_user_data` scope, which is granted only on Compliance Access Keys (`sk-ant-api01-...`) created in claude.ai. After provisioning one, she sends it in the `x-api-key` header:

```bash
curl --fail-with-body -sS -G \
  "https://api.anthropic.com/v1/compliance/apps/chats" \
  -H "x-api-key: $ANTHROPIC_COMPLIANCE_ACCESS_KEY" \
  -H "anthropic-version: 2026-10-21" \
  --data-urlencode "limit=100"
```